**Q: What do I actually come away with from AI Fluency for Scientists? I've sat through enough courses that were all theory.**

Claude Academy's AI Fluency for Scientists (beta) course pairs three abilities with three things you build. By the end you should be able to get help analyzing sensitive data without sharing the data, ask for answers you can check because the code, assumptions and sources are shown, and hand off a whole workflow and test whether the result can be trusted.

Along the way you build:

- a workspace where Claude already knows your research, so you stop explaining it
- an agent that finds new papers in your field and reports to you every week
- a five-task benchmark that shows whether a new model is better at your work